**I assumed the x/y values Claude returns for a click are read precisely off the screenshot. Can I treat them as ground truth?**

You can't. With the Claude computer use tool, Claude might make mistakes or hallucinate when it outputs specific coordinates for an action, such as the `coordinate` input of a `left_click`. To investigate a suspicious click, look at summarized thinking, an output that summarizes the model's reasoning; it can help you understand what the model intended and identify potential issues. You have to ask for it. The models that support the `computer_toolset_20260801` toolset, Claude Sonnet 5 and Claude Opus 5.5 among them, omit thinking text by default. Set `display: "summarized"` on the thinking configuration to receive it.